# Troubleshooting: a tool's audit log shows a person's name for Claude Tag's work

**Symptom.** Someone asked Claude Tag (Claude working in Slack, on a Team or Enterprise plan) to act in a connected tool. The tool's audit log attributes the action to that person and not to Claude Tag's service account, the account your organization provisioned for it.

**Background.** The identity Claude Tag uses depends on where the request was made.

| Where the request was made | Account used |
|---|---|
| Channel or group direct message (DM) | Claude Tag's own service accounts |
| Channel or group DM, after the asker allows their own connectors for their own request | The asker's connectors, recorded under the asker's name |
| One-to-one DM | The asker's own claude.ai account |
| One-to-one DM from someone with no connected Claude account | Claude Tag's own accounts, for a limited time |

**Likely cause.** The task ran on the member's personal connectors. Such work is logged under the member's name, whereas work through one of the organization's connections appears under the service account just as any user's actions would.

**What the thread shows.** Claude Tag normally puts its plan, progress and result in the Slack thread for the whole channel to see. A task that used personal connectors leaves the posted result there, while the detailed work stays in a session that only that member can open. Ask that member if you need the detail.

**Checking the service account.** Run one test task from a channel without allowing personal connectors. Have Claude Tag file a ticket or create a draft document in the connected tool, and confirm that the entry in that tool's own audit log is under Claude Tag's account.